Three departments at a department store chain have each worked out their own way of using AI, and when something breaks nobody knows whom to call. The head of digital asks who should own this once the pilots end.

Anthropic's Enterprise AI Transformation Guide for Retail recommends creating centers of excellence, which it describes as specialized teams dedicated to sustaining and expanding AI capabilities. The guide gives them three jobs. They develop best practices for implementation across functions, ensuring consistent approaches and knowledge sharing. They provide technical support and troubleshooting when users encounter challenges. They also systematically experiment with new use cases. Such a team would give the three departments a common approach and a place to take their problems.